An audit agent that gets cut off halfway through an action leaves the user without a summary of what it found. A better ending has the model notice that its tokens are running low, choose what matters most, and close with findings or a progress report. Supported Claude models, claude-fable-5-1 for example, do this when they are given a countdown of remaining tokens for the agentic loop. The countdown comes from setting a task budget, an advisory beta feature of the Claude API that requires `task-budgets-2026-03-13`.